A DevOps engineer, Ola, had Claude Code delegate a search of her team's shell scripts. One script launched Claude Code with `--dangerously-skip-permissions`, and the returned findings began with a bracketed line that she hadn't asked for:

```text
[harness: subagent output matched instruction-shaped pattern(s):
```

This marker line is added by subagent output scanning, the check Claude Code runs on the final report of each subagent (a helper with its own context) before Claude reads it. The scan prepends a line starting with that text when a report imitates a tag like `<system-reminder>` or mentions permission settings such as `bypassPermissions` or `--dangerously-skip-permissions`.

For permission-setting mentions like Ola's, the marker line is the only change, and the mentioned text stays as written. The line doesn't mean her script is malicious, since the scan makes no such judgment.